The Pliant listing in the Claude marketplace carries a security statement about its connector. According to that statement, Claude only accesses data permitted by the user's Pliant role, and changes require the user's approval. Pliant is a corporate card and spend management platform whose data the connector lets users query and manage in Claude.